**Q: Our services are in Go and Java. What are the filter names for finding a Claude Tag channel from its Slack IDs?**

Filter the list endpoints of the Claude Tag API (beta, Claude Enterprise organizations only) by Slack's own IDs. List Slack Workspaces accepts `slack_workspace_id`. List Slack Channels accepts `slack_channel_id` along with `slack_workspace_id`, which is required there, so a channel ID alone isn't enough.

The spelling differs by SDK language:

| Language | Workspace filter | Channel filter |
| --- | --- | --- |
| Java | `slackWorkspaceId` | `slackChannelId` |
| PHP | `slackWorkspaceID` | `slackChannelID` |
| C#, Go | `SlackWorkspaceID` | `SlackChannelID` |

Watch the casing between your two codebases: Java ends in `Id`, while Go capitalizes the first letter and ends in `ID`. The matching item gives you the channel's or workspace's ID in the Claude Tag API.